`result` is the field that tells a developer how each request in a Message Batch ended. It appears on every entry retrieved from the Message Batches API and indicates exactly one of four outcomes: the request `succeeded`, it `errored`, it was `canceled`, or it `expired`. When the outcome is `errored`, additional error information accompanies it, which helps when working out what went wrong with that request.